Where does the Asana token get applied when Claude calls Asana's HTTP API from a Claude Tag channel? The injection happens outside the sandbox, at the network boundary. The part of Claude Tag responsible for this step is the Agent Proxy, which handles the personal access token that an admin saved in the Asana connector.